Whether a Claude API feature is beta or non-beta settles both the imports and the call path in the Anthropic Java SDK. A beta feature such as context editing takes its types from `com.anthropic.models.beta.messages.*` and is called through `client.beta().messages()`. For a non-beta feature such as the memory tool, the types are in `com.anthropic.models.messages.*` and the matching path is `client.messages()`.

```java
// beta feature: client.beta().messages()
import com.anthropic.models.beta.messages.BetaContextManagementConfig;
// non-beta feature: client.messages()
import com.anthropic.models.messages.MemoryTool20250818;
```